Microsoft Foundry has two hosting options for Claude, and their model support for threshold compaction (beta, Messages API, automatic summarization at a token threshold) is not the same. Foundry hosted on Anthropic lists 17 models, while Foundry hosted on Azure lists seven. The ten that appear only under Anthropic hosting are Claude Fable 5.2, Fable 5.1, Fable 5, Mythos 5.2, Mythos 5.1, Mythos 5, Opus 5.6, Opus 4.7, Opus 4.6 and Sonnet 4.6.